**Attaching a HubSpot note, call, email, meeting or task to a record**

Linking an engagement record to the contact, company or deal it concerns can happen at either of two moments in HubSpot's CRM API. At creation, the links go in the `associations` array of the create body. Later, they are added through the v4 associations API. The `hubspot` plugin reference in anthropics/claude-tag-plugins lists `202` as the built-in note → contact type ID, and advises discovering IDs live from `GET /crm/v4/associations/{from}/{to}/labels` when in doubt, since a stale ID silently links the wrong records.

```
PUT /crm/v4/objects/notes/{fromId}/associations/contacts/{toId}
[{"associationCategory": "HUBSPOT_DEFINED", "associationTypeId": 202}]
```